A spend limit that you set on Claude Models on Google Cloud (Anthropic managed) makes requests return the spend limit error once it is reached. Spend toward it is counted at list prices, before discounts. The cutoff isn't instant: recent usage can take a few hours to count, so requests may go on succeeding for a while past your limit or past the usage tier's monthly cap. You pay for that extra usage too.